Usage credits are what Claude Tag runs on. Claude Tag is Claude working in a team's Slack channels on a Team or Enterprise plan, and both its channel messages and its tool actions draw from the organization's usage balance. Setup includes a step for buying credits, which you can skip and handle later from the Usage page. Until the balance is funded, however, Claude Tag stays silent in channels.